# Code Review: A Collector Rule for Claude Code Prompt Text

**Change under review.** Claude Code runs with `OTEL_LOG_USER_PROMPTS=1`, which adds prompt text to its OpenTelemetry export, where only prompt length is recorded by default. The author added an OpenTelemetry Collector processor to remove that text from `user_prompt` events in one pipeline:

```yaml
processors:
  attributes/drop-prompt-text:
    actions:
      - key: prompt
        action: delete
```

**Comment 1 (blocking).** The rule names one attribute, but `user_prompt` events carry the text in two, `prompt` and `prompt_text`. The second copy passes through. Delete both:

```yaml
processors:
  attributes/drop-prompt-text:
    actions:
      - key: prompt
        action: delete
      - key: prompt_text
        action: delete
```

**Comment 2 (blocking).** Defining the processor has no effect on a pipeline that doesn't list it. Add `attributes/drop-prompt-text` to each pipeline where the deletion should happen.

**Comment 3.** If tracing is on, the prompt also appears on the `claude_code.interaction` span under a third name, `user_prompt`. Neither key in the corrected rule matches it.

**Comment 4 (for awareness).** Two kinds of data arrive without any content flag, so this is a good moment to decide whether the backend should filter or redact them:

* `user.email` is included in telemetry attributes when Claude Code is authenticated via OAuth. It is sent only to the OTel endpoint we configure and never to Anthropic.
* The mobile simulator action event includes some tool arguments whether or not `OTEL_LOG_TOOL_DETAILS`, the flag that normally controls argument logging, is set. Examples are a URL's host and path in `sdk_host.url` and an app's bundle identifier in `sdk_host.bundle_id`.